Claude Models on Google Cloud (Google managed) identifies Claude Haiku 3.5 with the string `claude-3-5-haiku@20241022`. That model is retired on the platform. To migrate to Claude Haiku 5.5 there, change the ID as follows:

```text
Before: claude-3-5-haiku@20241022
After:  claude-haiku-5-5
```

The other migration steps from Claude Haiku 3.5 still apply, beginning with all the changes that Claude Haiku 4.5 code needs.